One label is on the encryption key that a furniture-rental company built in Google Cloud for its lease-renewal chatbot vendor. The company's engineer followed Anthropic's general guide and wonders whether the job is finished.

A second label is missing. When a vendor on Claude Platform registers a customer's own Google Cloud KMS key under Enterprise Frontier Safeguards (EFS), the customer adds `anthropic-efs-user-profile` at the step where the guide adds the organization label. Its value is the customer's user profile ID in lowercase, so `uprof_011CZkZCu8hGbp5mYRQgUmz9` becomes `uprof_011czkzcu8hgbp5myrqgumz9`.

Lowercasing applies to Google Cloud only; the matching Azure Key Vault tag keeps the capitals. With both labels set, the engineer sends the vendor the key's full resource name. The vendor confirms that the Google Cloud project is the customer's before registering, as Anthropic doesn't check key ownership.